**Q: Before I try it on my desk, what does the finished output of the LSEG plugin's `/analyze-bond-basis` look like, and what comes first?**

A: The `/analyze-bond-basis` command in the LSEG Financial Analytics Plugin tells Claude to lead with the basis trade assessment and the implied repo comparison, and to follow with the detailed analytics tables. The report has five parts: a future summary table, analytics for the cheapest-to-deliver (CTD) bond, a basis calculation table, historical context and a trade recommendation. The basis calculation table shows gross and net basis, and implied repo vs market repo. The recommendation takes one of three values: long basis, short basis or neutral.